**Q: My Claude API requests involve an advisor model. I've been pricing everything at my main model's rate. Is that total right?**

It isn't, because advisor iterations are billed separately at the advisor model's rate. To include them, loop over `usage.iterations`, pick the entries whose `type` is `"advisor_message"`, and price each one at that entry's own `model`. The Claude Cookbook cost optimization notebook does this in Python inside its helper `usage_cost(usage, model=MODEL, batch=False)`, which turns token counts into dollars and calls itself for each advisor entry:

```python
for it in getattr(usage, "iterations", None) or []:
    if getattr(it, "type", None) == "advisor_message":
        cost += usage_cost(it, model=it.model)
```

Here `cost` is the running total for the request. The helper looks prices up by model, so its price table needs an entry for the advisor model.